When members of a Claude Enterprise organization can't use skills, the add-ons that supply Claude with specialized knowledge and workflows, an owner needs to confirm two organization-level settings. One is "Cloud code execution and file creation" (sometimes labeled "Code execution and file creation"), and the other is "Skills." Both must be enabled. A Team organization depends on the same pair, although there the feature starts out enabled at the organization level. Either plan finds these settings by opening Organization settings > Plugins & skills and clicking the "Policy" tab.